**Q: To record which model a Claude Code subagent ran on, I just log `tool_input.model` from the `Agent` call. That's what it used, right?**

Not necessarily: `model` in `tool_input` is the optional alias that was requested. Read `resolvedModel` in the `tool_response` that your `PostToolUse` hook receives, and interpret it according to `status`.

On a `completed` response, from a foreground subagent, `resolvedModel` names the model the subagent started on. That can differ from the requested `model`, for example when `availableModels` or another override applies.

On an `async_launched` response, from a background subagent, it names the model in use when the agent moved to the background. Any swap that happened before backgrounding is already reflected in it.